`wrkspc_...` is the form of a workspace ID, and it is the value carried by the `anthropic-workspace-id` header in Claude API requests. The header is meant for API keys that are not scoped to one workspace. With the TypeScript SDK it is configured when the client is constructed, as a key and value inside the `defaultHeaders` option of `Anthropic`.

```typescript
import Anthropic from "@anthropic-ai/sdk";

const client = new Anthropic({
  defaultHeaders: { "anthropic-workspace-id": "wrkspc_..." },
});
```